`server_tool_use` is the block type that holds Claude's call to the tool search tool, the Claude API feature that finds and loads tool definitions on demand:

```json
{
  "type": "server_tool_use",
  "id": "srvtoolu_01ABC123",
  "name": "tool_search_tool_regex",
  "input": { "pattern": "weather", "limit": 10 }
}
```

Anthropic's servers run that search, so the application has nothing to answer. If the next request contains a `tool_result` for the `srvtoolu_...` ID, the API rejects the request. The application's job is to run the discovered tool that Claude went on to call and to put that tool's `tool_result` in a user message.